A freelancer has delivered a parking-garage help assistant built on Claude in Microsoft Foundry. The handover document needs a paragraph for the client's bookkeeper explaining who charges for the AI usage and where the charge will show up.

Claude in Microsoft Foundry bills through the Azure Marketplace. Usage is expressed in Claude Consumption Units (CCUs), which are metered hourly, and the total is invoiced monthly in arrears on the customer's Azure bill. Costs are managed through the Azure subscription.

So the handover paragraph can say: look at the Azure bill, expect the usage in CCUs, and expect it after the usage has happened. Nothing is prepaid, and there is no CCU balance or commitment. The CCU price, conversion mechanics and per-model token rates are listed in the Claude in Microsoft Foundry pricing.